Some ad campaigns cannot be judged, either because no conversion tracking exists or because they have not reached the minimum volume of data. Declining to rate them is far better than giving a confident judgment based on nothing, according to the ad-manager skill in Anthropic's Small Business plugin. Its diagnostics reference gives such campaigns the status "No verdict" and treats it as a real status alongside Working, Watch and Problem.